**4% cheaper, 3.0 points worse: urgency cues on hard physics**

Telling Claude Opus 5.5 to hurry returned little on research-level physics. Working alone, it spent 4% less money and 7% less time on the typical problem and lost 3.0 points out of 100, with a 95% interval of 0.4 to 5.6 lower. A team of agents saw no clear score effect and at most 3% movement in typical time. The 70 internal problems derive from CritPt but can't be compared with published scores. The technique was a "time matters" sentence plus an elapsed-time clock shown on every request.